After a move to a new computer, you may find your saved skills, uploaded plugins, and scheduled tasks present in Claude Desktop but switched off. That is the expected result in Claude for Government, and those items transfer only where your organization allows them. Your conversations transfer as well, with their files and Claude's memory. All of this describes what happens when you import a zip file that you exported yourself and select Import as my own.